Database schemas, API documentation, company policies, domain knowledge and detailed workflow guides can all shape how Claude works through a task, yet they need not sit in a skill's main `SKILL.md` file. Anthropic's plugin-dev toolkit suggests storing them separately, where they enter context only once Claude decides it needs them, which leaves `SKILL.md` lean. In a Claude Code plugin skill, that separate home is the `references/` directory, as plugin-dev's skill-development skill explains.